# How to send a first Python request to Claude in Amazon Bedrock

Claude in Amazon Bedrock serves the Messages API on the `bedrock-mantle` endpoint, at URLs of the form `https://bedrock-mantle.{region}.api.aws/anthropic/v1/messages`. Request bodies have the same shape as on the Claude API, and streaming is standard SSE.

**Step 1: Install the package with its Bedrock extra.**

```bash
pip install -U "anthropic[bedrock]"
```

**Step 2: Choose a region.** Pass `aws_region` when you create the client, or set the `AWS_REGION` environment variable. With neither in place, the Python SDK tries `AWS_DEFAULT_REGION`.

**Step 3: Supply credentials.** Credentials passed at client creation are used first. If you pass none, the client prefers the `AWS_BEARER_TOKEN_BEDROCK` environment variable, which holds a bearer token (an Amazon Bedrock API key). That variable outranks the client's AWS credential chain, which includes `AWS_ACCESS_KEY_ID`, `AWS_SECRET_ACCESS_KEY`, and `AWS_SESSION_TOKEN`.

**Step 4: Create the client and send a message.**

```python
from anthropic import AnthropicBedrockMantle

client = AnthropicBedrockMantle(aws_region="us-east-1")

message = client.messages.create(
    model="anthropic.claude-opus-5-5",
    max_tokens=1024,
    messages=[{"role": "user", "content": "Hello, Claude"}],
)

print(next(block.text for block in message.content if block.type == "text"))
```

The client class is `AnthropicBedrockMantle`, imported directly from `anthropic`. The model is named by the ID `anthropic.claude-opus-5-5`. This example sets the region in code and passes no credentials, so the lookup order from step 3 decides how the request is authenticated. The last line goes through `message.content`, a list of content blocks, and prints the text of the first block whose `type` is `"text"`.